Unlike its remote counterpart, the Compliance API's local session list, `GET /v1/compliance/apps/sessions/local`, accepts no user filter and no organization filter. It returns metadata, without transcript content, for every linked organization that the Compliance Access Key can read. Time is the dimension it can be narrowed on, through five parameters: `created_at.gte`, `created_at.gt`, `created_at.lt`, `created_at.lte`, and `updated_at.gte`. The endpoint is available only to Claude Enterprise organizations and covers sessions that ran on users' machines.